# Decision Guide: Filling In a Claude Design System

A design system gives Claude your brand's colors, type and components (beta on Pro, Max, Ultra, Team and Enterprise plans, not on Free). The best way to fill one in depends on where the brand is kept today.

**The brand is in code.** Choose **Sync from GitHub**. Claude asks which repository to read and what to bring in, then imports colors, type styles, spacing, corner radii, fonts, logos and docs. It is designed not to alter the repository. A second route for code appears when you start from the message box (+ > Design system > New design system): **Using Claude Code** has Claude Code read the repo's tokens and components. The other choice there, **Using Claude**, opens an empty design system beside a new conversation.

**The brand is in a design tool, shared drive or wiki connected to Claude.** Choose **Build from connectors**. Claude looks through your connectors for brand or design work, reports what it found and offers to build from it.

**The brand is in files.** Choose **Upload brand files** for logos, fonts, a guidelines PDF, a token file, or a few finished slides or screens. Include examples of the brand in use where you can, because finished decks and product screenshots offer more material than a guidelines PDF by itself.

**The brand is already a design system in standalone Claude Design (claude.ai/design).** Migrate it and skip the rebuild. Before migration it shows a Standalone tag in Settings > Design systems, and Claude cannot use it in conversations.